**Windows PC with an NVIDIA GPU. What are my options in Claude Science beyond the default virtual machine?**

There are two. Running code directly lets Claude Science use your Windows software, all your cores, or your NVIDIA GPU. Connecting to WSL suits large files, large jobs, or your NVIDIA GPU.

Running directly leaves your files less protected than in the virtual machine. Malicious code could reach them, and code can permanently delete files in folders you add.

Direct mode needs Claude desktop app version 19.28495 or later and Windows 11 24H2 or later with the November 2026 update. Arm PCs need the app's Arm version, 19.39161 or later, and Windows 11 26H1 isn't supported there yet. On Team and Enterprise plans, an Owner must allow it.